**So there's apparently more than one way to get a PDF into a Claude API request, and I'm not sure which to pick. One file is on a public site, one's on my laptop, and one is a huge handbook I'll query every day.**

Each of your files fits a different source kind for the `document` content block. Reference the publicly hosted PDF by its URL. Send the laptop file as base64-encoded data, which suits a PDF on your local system or one without a URL. Upload the handbook with the Files API and reference it by `file_id`, the option for large or repeatedly used PDFs, which keeps request payloads small.

Check your platform first, because it determines which kinds are available. Amazon Bedrock, for instance, accepts base64 sources only.